Built-in tools with web access off, plus a linter that your code supplies, fit in a single agent definition in Claude Managed Agents (beta `managed-agents-2026-04-01`). The `tools` array on the raw HTTP call `POST /v1/agents` takes both entries. For the built-ins, add `agent_toolset_20260401`, put the policy at `default_config.permission_policy`, and disable `web_fetch` and `web_search` in `configs`. For the linter, add a `custom` entry whose `permission_policy` is a direct field.

```json
"tools": [
  { "type": "agent_toolset_20260401",
    "default_config": { "permission_policy": { "type": "auto" } },
    "configs": [{ "name": "web_fetch", "enabled": false }, { "name": "web_search", "enabled": false }] },
  { "type": "custom", "name": "run_linter",
    "description": "Run the project linter on a file",
    "input_schema": { "type": "object",
      "properties": { "file_path": { "type": "string", "description": "Path to lint" } },
      "required": ["file_path"] },
    "permission_policy": { "type": "auto" } }
]
```

Calls that pause under `auto` should get `deny` when no one is watching the run.